A Python developer is starting a tool that drafts meeting notes for a consulting firm. The firm has settled on Claude Opus 4.6 through Amazon Bedrock, and she needs an install command for the setup script that won't pull in an incompatible release.

For Bedrock's `bedrock-runtime` endpoint, the Anthropic Python SDK is installed with the `bedrock` extra and an upper version limit:

```bash
pip install -U "anthropic[bedrock]<2"
```

The `<2` limit holds the package on the last major version before API version `2026-10-21`. That matters for her model. The latest SDK sends `2026-10-21` by default, even through Bedrock, and Claude models numbered 4.6 or lower don't support it there. Without the limit, an upgrade could leave her requests returning a 400 error.